**Decision guide: picking a Mantic tool by its name**

Mantic's listing in the Claude marketplace gives tool names without individual descriptions. This guide sorts three groups of those tools (forecast, scenario, and dashboard and search) by the words in their names.

*When the subject is a forecast itself,* the candidates are `get_forecast`, `inspect_forecast` and `get_forecast_structure`. For more than one forecast, the plural names are `list_forecasts` and `get_question_forecasts`.

*When the subject is how a forecast has moved,* three names refer to history or change: `get_forecast_history`, `compare_forecast_changes` and `explain_forecast_change`.

*When the subject is a distribution,* look for the abbreviation CDF, short for cumulative distribution function. It appears in the singular in the forecast tool `get_forecast_cdf` and in the plural in the scenario tool `get_scenario_cdfs`.

*When the subject is scenarios,* Mantic has four tools. Besides `get_scenario_cdfs`, they are `propose_scenarios`, `add_scenarios` and `get_forecast_scenarios`. The last of these begins with the same `get_forecast` prefix as several forecast tools.

*When the subject is a dashboard,* `list_dashboards` names the dashboards themselves, while `add_question_to_dashboard` and `remove_question_from_dashboard` form a pair that names a question and a dashboard together.

*When something has to be found first,* there are two search tools. One is called simply `search`, and the other, `search_dashboard_questions`, names dashboard questions as its target.